Dana, a product counsel, reads a clause saying the customer may direct how her company handles the data at any time, and that her company must comply. Nothing limits what those directions could be.

For this clause she can use the dpa-review skill from the privacy-legal plugin in Anthropic's claude-for-legal repository. The skill reviews a Data Processing Agreement (DPA) against a team's playbook. Since the customer sent the DPA, Dana's company is the processor and gets the defensive review. When a customer's DPA lets the customer issue binding "instructions", the skill treats that as open-ended operational control over the processor. Its fix is a definition: it tells Claude to define instructions as "documented in the Agreement or agreed in writing". Instructions then cover only what the Agreement records or what is agreed in writing.